# Decision guide: who decides what when using `/claim-chart`

Anthropic's claude-for-legal repository includes a `/claim-chart` skill in its `litigation-legal` plugin, which charts patent claims or civil causes of action element by element. The questions below show where the skill directs the work and which choices stay with the lawyer.

**Are you testing your own product against someone else's patent?**
If so, the skill tells Claude to route the matter to `ip-legal:fto-triage`, the FTO (freedom to operate) skill, while using the claim-chart format. FTO triage applies the same mechanics from the potentially-accused posture.

**Is the meaning of a patent claim term disputed?**
The skill does not decide claim construction. It flags the disputed terms and builds the chart under stated assumptions.

**Is it unsettled which elements control a civil claim?**
That question is also left undecided by the skill. It flags the baseline elements and charts on assumptions that it spells out.

**The chart is written. What happens next?**
Claude closes with the next-steps decision tree from the `## Outputs` part of CLAUDE.md, with options customized to what the run produced. Five default branches serve as a starting point:

- draft the X
- escalate
- get more facts
- watch and wait
- something else

These branches are not a lock-in. In the skill's words, "The tree is the output; the lawyer picks."

**Does the chart need to be served or filed?**
An attorney does that. The skill serves nothing, files nothing and signs nothing, and every output it creates is a draft.